**Anthropic has four key types I keep mixing up. Yes or no for each: Compliance API?**

- **Compliance Access Key** (`sk-ant-api01-...`): yes.
- **Console Admin API key** (`sk-ant-admin01-...`): yes, for the Activity Feed and Safety Cases.
- **Analytics API key**: no. Its job is the Claude Enterprise Analytics API.
- **Claude API key** (`sk-ant-api03-...`): no. You create it at `platform.claude.com/keys/api-keys` and use it to call Claude models through the Claude API.

Watch the `api01` and `api03` prefixes, since they differ by one digit and only the first belongs to a compliance credential. The Analytics API key is made on the same claude.ai API settings page as the Compliance Access Key, yet it gives no Compliance API access.